A revenue operations analyst named Tomás keeps two lists that never meet: the accounts in his company's CRM (its customer relationship management system) and the people who signed up for a free trial. He wonders which of them resemble the customers his company serves best, and which are ready to buy. Onfire, a connector on the Claude marketplace, is built around that question. According to Onfire, its Account Intelligence Graph blends a customer's first-party data, meaning CRM records and trial signups, with Onfire's own proprietary external data. Onfire says AI then refines the combined data to surface ICP-fit accounts, those matching the ideal customer profile, and high-intent buyers. For Tomás, his own records are one input and Onfire's outside data is the other.